**I'm new to the Claude Compliance API. I want activities from a certain date range only. Is there a start and end date option somewhere?**

There is, under the `created_at` query object of `GET /v1/compliance/activities`. It has four optional fields, and each takes a date-time string in RFC 3339 format:

- `gt` keeps activities created after the given time.
- `gte` keeps activities created at or after it.
- `lt` keeps activities created before it.
- `lte` keeps activities created at or before it.

Choose `gte` or `lte` when an activity stamped exactly on the boundary should be included, and `gt` or `lt` when it should not. For all of March 2025 in UTC, for example, set `gte` to `2025-03-01T00:00:00Z` and `lt` to `2025-04-01T00:00:00Z`.